Parcha, a company that provides AI customer due diligence to banks and fintechs, used the Claude Agent SDK to build a fully agentic open-source intelligence research product for compliance analysts. According to Anthropic's customer case study, development took two weeks. The case study describes the result as essentially "Perplexity for AML compliance," where AML stands for anti-money laundering.